Enterprise Frontier Safeguards (EFS) keeps an organization's stored Claude prompts and responses in that organization's own cloud account. EFS is in beta. It's available under the organization's agreement with Anthropic, and examples of such agreements are the Internal use only terms, the Commercial Terms of Service, and the Service Specific Terms.